**Why the Claude MSIX installs completely or not at all**

Cowork's virtual machine in Claude Desktop for Windows is run by a background service whose registration needs administrator privileges. The MSIX package either registers fully, service included, or fails. Approving the administrator prompt in Claude Setup meets the requirement, and so does system-context provisioning:

```powershell
Add-AppxProvisionedPackage -Online -PackagePath "Claude.msix" -SkipLicense -Regions "all"
```

Per-user routes do not: an Intune line-of-business app assigned to users, or `Add-AppxPackage` without admin rights, ends in error 0x80073D28.